**Q: Other developers have already published MCP servers that do what I need. Do I still have to write my own server to use them? I'm new to this and a bit lost.**

No. If your goal is to connect to existing MCP (Model Context Protocol) servers built by other developers, you might build just an MCP client and leave the server out. Real-world projects typically implement one side only, a client or a server. To get a sense of the client's role, look at the CLI chatbot in the Claude Academy course "Claude with Google Cloud's Vertex AI", where the MCP client handles user interactions, communicates with Claude, and talks in both directions with an MCP server. That project includes its own server purely for learning.